**Q: I'm moving existing Messages API calls into Claude batches by copying the parameters over. Which settings do I need to strip out first?**

Check your request bodies for four settings and one feature. A request inside a Claude Message Batches API batch can't set `stream`, `speed` or `fallbacks`, and it can't set `max_tokens: 0`. Async tools are also unavailable in a batch, which rules out both the wait tool and the `status` field on a `tool_result` block.

So if your current code streams responses or passes a `fallbacks` value, remove those fields before placing the parameters in a batch entry's `params` object. `max_tokens` itself is fine with a nonzero value such as `16000`. Most other Messages API features carry over, including vision, tools and caching.